**Where Claude Cowork is available**

Claude Cowork belongs to the paid plans: Pro, Max, Ultra, Team, and Enterprise. Within those plans, access depends on the surface a person opens it from, and Enterprise has extra conditions on two of the three surfaces.

The desktop app is the simplest case. Claude Desktop for macOS, Windows, and Linux (beta) supports Cowork on all five paid plans. People download or update it at claude.com/download.

The web and Claude Mobile form the second surface. Pro, Max, Ultra, and Team plans have Cowork there, and on Team it is in beta. An Enterprise organization gets Cowork on web and mobile only when an owner enables it.

The third surface is the side panel of Claude in Chrome, the extension that lets Claude use a person's own Chrome browser. Every paid plan can use Cowork in the side panel. On Enterprise plans, an owner first has to enable two things: Claude in Chrome, and Cowork in the cloud, which runs sessions on Anthropic's infrastructure. Enabling only one of them is not enough.

How Cowork appears on screen also varies. The new Claude experience combines chat and Cowork, and it is rolling out to Pro, Max, and Ultra plans. Team and Enterprise organizations have it where **Chat and Cowork unified** is turned on. In an organization that hasn't turned that on, chat and Cowork remain two separate options.